# Custom inference headers missing from Claude Desktop requests

When Claude Desktop stops sending custom inference headers after October 7, 2026, 12:00 PM Pacific Time, an outdated key name in the managed configuration is one cause. Release v1.40609.0 (2026-08-27) announced that the gateway-named header key would be accepted only until that date. Administrators fix this by moving the headers from the deprecated `inferenceGatewayHeaders` to the current key, `inferenceCustomHeaders`.